Support teams that handle their ticket queue in Zendesk, Freshdesk, Help Scout, Intercom or Front have a plugin in the Claude marketplace aimed at that work. According to its listing, it works the queue in all five of those help desks, going through Zapier to do so. The plugin is called Zapier for Customer Support, and its page is claude.com/marketplace/plugins/zapier-for-customer-support.